**Timeline of one terminal session in Claude Code 2.1.281**

This imagined session follows a developer through four behaviors that changed in version 2.1.281 of Claude Code, Anthropic's coding tool for the terminal.

**At the start.** The developer wants to edit a hook and opens `/hooks`. The hook's detail screen says what kind of hook it is and where to change it. Earlier versions always pointed at settings.json.

**Partway through a turn.** While a tool is still running, the developer types a new message and uses send now, which is ctrl+enter or ctrl+x ctrl+s. The running tool moves to the background. Before this release, send now cancelled the turn.

**During a review.** An `/ultrareview` is running, and it appears in `/tasks`, the background tasks list. The developer presses `x` on it. Claude Code asks for confirmation before it stops the review.

**Building a page.** The developer asks for an artifact page that needs a script. The Artifact tool lets Claude load scripts from unpkg.com in artifact pages as of 2.1.281.

**At the end.** Under the prompt, one footer pill stands where the session's separate artifact links used to be. It takes one of two forms:

```text
⧉ name
⧉ N
```

The pill opens `/artifacts`, where this session's artifacts come first in the list.